Hannah's legal-research tool sends the same long set of case notes with every question to the Claude Messages API. Her dashboard charts `input_tokens` from each response as "request size", and the numbers look far too small for that much text.

That field is only one part of the total. In the `usage` object, the total input tokens of a request is the sum of three fields: `input_tokens`, `cache_creation_input_tokens` (input tokens used to create the cache entry) and `cache_read_input_tokens` (input tokens read from the cache). The two cache fields can be null, so her Python treats null as zero:

```python
usage = response["usage"]
total_input = (
    usage["input_tokens"]
    + (usage.get("cache_creation_input_tokens") or 0)
    + (usage.get("cache_read_input_tokens") or 0)
)
```

With illustrative values of 50, 0 and 9,000, the request's total input is 9,050 tokens.